Giving a customer time to collect its application material comes before creating any enrollment link, when a Claude Platform vendor refers that customer to Anthropic for zero data retention (ZDR). The referral should happen only if the customer needs ZDR, fits the conditions for applying and is likely to qualify. The link, made for the customer's user profile, follows when the customer says it's ready. What the vendor sends first is Anthropic's guide titled "Apply from a vendor's link."